**A model for summarizing documents at production scale**

Take a pipeline that summarizes documents all day and consumes 100M input tokens and 10M output tokens. At $2.00 per million input tokens and $10.00 per million output tokens, that usage comes to $200 plus $100, or $300. Those are the Claude API rates of the model intended for high-volume production workloads, which is Sonnet, requested with the ID `claude-sonnet-5-6`.